**Two Claude models were retired on February 19, 2026, right? What happened to the Sonnet one, and did academics have any recourse?**

Yes, the two were Claude Sonnet 3.7 and Claude Haiku 3.5. For Claude Sonnet 3.7 (`claude-3-7-sonnet-20250219`), all requests returned an error from that date, and Anthropic recommended upgrading to Claude Sonnet 4.6. Claude Haiku 3.5 (`claude-3-5-haiku-20241022`) was handled differently: it returned errors on the Claude API but remained available on Amazon Bedrock and Google Cloud.

Researchers did have a route. For this retirement, they could request ongoing access through the External Researcher Access Program, which is described in the Claude Help Center. That access came by request.